To review a sales team's recent work, a user might ask Claude, "Show me the breakdown of tasks completed by reps over the last 30 days." To start new outreach, the request could be "Find champions from my customer accounts who recently started new roles, get their verified emails and mobile numbers, and draft a sequence." Both are example prompts offered on the Claude marketplace page for the Unify plugin, which finds, enriches and sequences prospects.